Two teammates at a property management office have opposite complaints about their custom instructions for Claude. Hers switch on for requests that have nothing to do with them, and his stay silent when he needs them. Both wrote skills, SKILL.md files whose description field tells Claude when to activate them. Anthropic's guide "How to create Skills" names both failures. An overly generic description causes inappropriate activation, and a description that leaves out use cases causes missed activations. She should narrow her wording and add a boundary, as the guide's strong PDF example does with "Not for simple PDF viewing or basic conversions." He should add the use cases that his description omits. The guide also advises refining descriptions when triggering proves inconsistent in real use.